**What's the difference between `server_unsupported` and `server_unavailable_disabled` in a Claude Desktop diagnostic report, and can I just switch the checks off for good?**

Both are `no_verdict` reasons about the model provider's Auto mode review on an LLM gateway deployment. With `server_unsupported`, the provider doesn't run the review for this model or key. With `server_unavailable_disabled`, the provider has turned the review off. The remedy is the same for both: use a provider and model that run the review. Turning off **Server-side Auto mode checks** is only a stopgap, available while Claude Code's built-in safety check still exists to review actions. That check ends on February 16, 2027, at 10 AM Pacific Time (18:00 UTC), for all organizations.